**Getting a spec, proposal or plan write-up as a doc link**

Some documents are written for other people to read: specs, proposals and write-ups of plans, for instance. A user who asks Claude for one of these can have the request sent to Claude Docs and then receive the doc's link from Claude after drafting is done. This routing depends on Claude being connected to Claude Docs through claude-docs, a plugin found in the anthropics/claude-tag-plugins GitHub repository from Anthropic.